# Exercise: predict the header before you run the code

Each setup below uses an Anthropic SDK release for API version `2026-10-21`. Decide whether the API key leaves in `Authorization: Bearer <key>` or in `X-Api-Key`, then compare with the answers.

1. C# v13: `ApiKey` is set on `ClientOptions`.
2. C#: `ApiKey` is set in `AwsClientOptions`, and a second client uses `AnthropicFoundryApiKeyCredentials`.
3. Java: the key comes from the `anthropic.apiKey` system property.
4. Java: `apiKey` is called on the `AwsBackend` builder, and separately on the `FoundryBackend` builder.
5. Java: `AnthropicOkHttpClient.builder().putHeader("X-Api-Key", apiKey).build()`.
6. TypeScript v1: `defaultHeaders: { "X-Api-Key": apiKey, Authorization: null }`.

**Answers**

1. `Authorization`. `ApiKey` on `AnthropicClient` and `ANTHROPIC_API_KEY` go the same way.
2. The first key uses `Authorization` in the `Anthropic.Aws` release that depends on v13, as does `ANTHROPIC_AWS_API_KEY`. The Foundry key stays in `x-api-key`. `ApiKey` in `MantleAwsClientOptions` was a bearer token beforehand.
3. `Authorization`, like `ANTHROPIC_API_KEY` and `apiKey` on the `AnthropicOkHttpClient`, `AnthropicOkHttpClientAsync` and `AnthropicBackend` builders.
4. `AwsBackend` uses `Authorization`, and this is no change: together with `BedrockBackend` and `BedrockMantleBackend`, it already sent a bearer token. `FoundryBackend` continues with `x-api-key`.
5. `X-Api-Key`. Calling `putHeader` instead of `apiKey` is how a Java client serves a proxy that reads that header.
6. `X-Api-Key` alone, since the `null` keeps the key out of `Authorization`. The same `Authorization: null` is the only way v1 accepts to say that a proxy adds the credential to a client that has none. The alternative from v0, `"X-Api-Key": null`, is no longer accepted.